An engineering-design assistant company has someone open every large customer's record each morning to see whether approval for enterprise safeguards was granted or taken away. The team would rather be told when something moves.

Claude Platform provides a webhook event for platforms offering Enterprise Frontier Safeguards (EFS): `user_profile.program_status_updated`. It says that a customer's EFS status might have changed. Anthropic sends it, for example, when it approves or withdraws approval, when one of the features covered by the approval becomes `inactive`, or after the platform ends EFS for a customer.

The team subscribes a webhook endpoint and treats each event as a prompt to look. The handler retrieves the user profile named in `data.user_profile_id` with `GET /v1/user_profiles/{id}` and reads `programs.efs`. A scheduled check is still needed for changes that send no event, such as a user profile's deletion.